`https://api.anthropic.com` turns up at three points in a sample GitHub Actions setup for Workload Identity Federation with the Claude API. The job names it when asking GitHub for a token, either through `"$ACTIONS_ID_TOKEN_REQUEST_URL&audience=https://api.anthropic.com"` or through the JavaScript call `core.getIDToken('https://api.anthropic.com')`. The Anthropic federation rule expects it with `"audience": "https://api.anthropic.com"` in its `match` object. Between those two points it travels inside the token itself. The value is the token's audience, and the claim that carries it is `aud`.